Model support for Linked billing (beta, Claude API), where customers pay for a product's Claude usage through their own organization, covers these IDs:

- Fable: `claude-fable-5-2`, `claude-fable-5-1`, `claude-fable-5`
- Mythos: `claude-mythos-5-2`, `claude-mythos-5-1`, `claude-mythos-5`, `claude-mythos-preview`
- Opus: `claude-opus-5-6`, `claude-opus-5-5`, `claude-opus-5`, `claude-opus-4-8`, `claude-opus-4-7`, `claude-opus-4-6`, `claude-opus-4-5-20251101`
- Sonnet: `claude-sonnet-5-6`, `claude-sonnet-5-5`, `claude-sonnet-5`, `claude-sonnet-4-6`
- Haiku: `claude-haiku-5-5`, `claude-haiku-4-5-20251001`